**The `downloadable` field in Files API metadata**

`downloadable` tells you whether the Files API lets you download a file. Anything you upload has `"downloadable": false`, and a download attempt on it returns a 400 error. Files created by skills or by the code execution tool show `"downloadable": true` and can be fetched. In the Python SDK, with the `file_id` of a generated file:

```python
file_content = client.files.download(file_id)

file_content.write_to_file("downloaded_file.txt")
```